**In-app cloud sign-in versions for Claude Code**

In-app cloud sign-in is the setup in which Claude Desktop signs users in to their cloud provider, and Claude Code reads the same fields for it on the Enterprise Admin Console's **Connection** page. Claude Code supports in-app Google sign-in in 2.1.340 and later. It supports in-app Workforce Identity or Entra ID sign-in in 2.1.345 and later, unless the sign-in flow is `broker` and browser sign-in hasn't been allowed. Admins should set up the sign-in before developers update to the version that has it.